**When I close a matter with the matter-close skill, does it rewrite the matter's main file with the outcome?**

No, it only adds to the end. The matter-close skill, part of the litigation-legal plugin in Anthropic's claude-for-legal repository, tells Claude to append a closing block to the bottom of the matter's file:

```
~/.claude/plugins/config/claude-for-legal/litigation-legal/matters/[slug]/matter.md
```

Here `[slug]` stands for the identifier of the matter being closed. Claude is instructed not to modify any of the earlier sections of `matter.md`, and the skill's stated reason is that those sections are the historical intake. What was written about the dispute at intake therefore stays as it was, and the close appears beneath it as new text.